**Diagnosing a 404 on a Managed Agents thread stream**

Getting a 404 while trying to stream a single thread in Claude Managed Agents has two explanations to check. One is an absent beta header: the thread endpoints are gated behind the managed-agents beta, so requests must send `managed-agents-2026-04-01`. The other is a mistaken URL. Although the Python SDK method is named `client.beta.sessions.threads.events.stream`, the HTTP path does not end in `/threads/{thread_id}/events/stream`. The correct ending is `/threads/{thread_id}/stream`, placed under `/v1/sessions/{session_id}`.